# Pre-launch procedure for apps that build their own `messages` array

Claude Fable 5.2 applies a prefix check to each Messages API request. The check fails, and the request gets a 400 error, when thinking blocks are sent back after `system`, `tools`, or earlier messages were changed partway through the conversation. Work through these steps before replacing Claude Fable 5.1 or Claude Opus 5.5.

1. **Establish who owns the history.** If Claude Managed Agents, the Claude Agent SDK, Claude Code, or claude.ai manages it, you have nothing to change. Continue only if your own code constructs `messages`.

2. **List what your code alters between requests.** Look for anything that rewrites the system prompt, changes the tool definitions, or modifies an earlier message. Thinking that already comes after such a change is invalid, and a later request containing it is rejected.

3. **Test on the model you run today.** The test for prefix check failures can be run against Claude Fable 5.1 or Claude Opus 5.5, which exposes these edits before any production traffic moves.

4. **Add a second run for unpinned MCP tools.** With the MCP connector, unless you pin a server's tool list, run the test against `claude-fable-5-2` too. Claude Fable 5.1 and Claude Opus 5.5 thinking blocks don't treat a changing tool list as an edit, but Claude Fable 5.2 blocks do.

5. **Plan for conversations already in progress.** Those started on Claude Fable 5.1 or Claude Opus 5.5 may continue on Claude Fable 5.2. Reasoning from Claude Fable 5.1 carries over, because Claude Fable 5.2 reads its blocks. A carried-over conversation whose `system`, `tools`, or earlier messages were edited can still receive the 400 error.